**Q: Where do I see which outside tools Claude can hook into from Word?**

Click the **+** button below the chat input, then select **Connectors**. That shows the available options. Connectors are links to external tools that give Claude context beyond the document or email you have open.

The steps aren't specific to Claude for Word. The same **+** button and **Connectors** option appear in every Claude for M365 add-in, so they also work in Claude for Excel, PowerPoint, and Outlook.

When you sign in directly with your Claude account, connectors are enabled in your Claude settings. On a third-party platform such as Amazon Bedrock, Google Cloud Vertex AI, Microsoft Foundry, or an LLM gateway, they are the MCP servers your admin configures.